Fourteen project IDs and one account manager's user ID go into a single request from an interior design studio's year-end recap tool. The goal is every cloud session in those Claude Enterprise projects. The answer is a 400.

The `project_ids[]` filter on the Compliance API remote session list (`GET /v1/compliance/apps/sessions/remote`) fits the goal, but each request must follow its rules:

* It carries 1–10 project IDs.
* Every ID belongs to a project in the new projects experience, shown by `is_coordinated` being `true` in List projects.
* The projects together hold no more than 5,000 sessions.
* `user_ids[]` is not sent alongside it.
* It covers exactly one organization.

Breaking any rule returns a 400. The studio's developer removes the user filter, drops any classic projects, and splits the remaining IDs into batches of ten or fewer, with smaller batches for busy projects.